**What channel connections let Claude Tag do**

Connections, the links between a channel and a team's tools in Claude Tag, let Claude go directly from a discussion to the work itself. With the right tools connected, Claude can:

- **Sales:** pull the account from the CRM before a call
- **Data:** run the warehouse query that answers the question in the thread
- **Support:** draft the reply on a support ticket
- **Engineering:** open the pull request for the fix the team just agreed on